**Where to see PDF handling and embeddings demonstrated for Claude**

Developers who want a hands-on demonstration of handling PDFs or working with embeddings alongside Claude can find one in Jupyter notebook form. The notebooks are interactive, and those two subjects are examples of the functionality that they show. According to the evaluation in Anthropic's retrieval augmented generation (RAG) guide dated July 2, 2024, the collection that offers them is the Claude Cookbook.